**Before and after: two messages from an eval-building session**

`/claude-api build-eval`, part of the `claude-api` skill, has an assistant interview a developer and build an eval (inputs, a runner and a grader) for a Claude app. These two drafts show how its messages are meant to read.

*Asking for decisions, before:* "How would you like to grade this, and where should the inputs come from? Tell me your thoughts."

*After:* one call to `AskUserQuestion`, the tool that presents multiple-choice questions. Grader type, the origin of the inputs, the meaning of "good" and the guardrails that matter are all decisions that go through it. A call batches up to four related questions, and each question offers two to four concrete options. The assistant's pick is listed first and labelled "(Recommended)". No hand-written "Other" choice is added, because the tool appends a free-text one automatically.

The rewrite works because reacting to "here's what I'd do - OK?" is much easier than answering an open question from scratch. A developer who trusts the defaults clicks through in seconds, and one who disagrees overrides at the exact point of disagreement. If `AskUserQuestion` isn't available, the assistant asks one short question at a time.

*Reporting results, before:* a long chat message with every case, its prompt and its score.

*After:* a one-line headline and the path to `report.html`. That pairing is preferred over listing individual cases, prompts or per-case scores in the chat. The exception is narrow: one or two specific cases may be called out when there is a reason for the developer to look at those first.